At a university that signs in with Kerberos, a researcher expects her ticket to follow her onto the login node, because her `~/.ssh/config` entry says `GSSAPIDelegateCredentials yes`. In a Claude Desktop remote session, the node doesn't have it.

Kerberos delegation passes the user's ticket to the host, and the connection that carries a Claude Desktop SSH session leaves `GSSAPIDelegateCredentials` off with either client, OpenSSH or built-in. The host therefore doesn't receive her ticket over this connection, whatever the entry says. GSSAPI authentication itself still applies with the OpenSSH client. Jump hosts follow a different rule: a `ProxyJump` host is reached by a separate `ssh`, which applies the jump host's own entry. If she uses one, that entry's settings deserve a separate look.